A data engineer is loading plugin release records into a warehouse table and has to choose how to parse the date column. Guessing the format from one sample feels risky to him.

The records come from Create Plugin Version, the Plugins API endpoint that adds a version to an organization-owned Plugin in a Claude Enterprise organization. It returns a PluginVersion object, and that object's `created_at` field is a string in RFC 3339, a standard date-time format. An example response has:

```json
"created_at": "2026-03-14T09:26:53.589793Z"
```

The sample value has a date, the letter `T`, a time with six fractional digits and a trailing `Z`. He points an RFC 3339 parser at the column instead of slicing the string by position. Unlike `created_by` or `release_notes`, `created_at` is typed as a plain string with no null option.